**Q: Where is analytics chat in Claude? I can't find it.**

It's a tab inside Analytics, which you reach from your name menu:

1. Sign in to your Claude account.
2. Click your name in the lower-left corner and select "Analytics."
3. Click the "Analytics Chat" tab.

From there you can type questions about your organization's Claude usage and get a chart with a short summary. The feature is available on the Enterprise plan and needs the same permissions as the rest of the analytics dashboard, so anyone who can see the All activity view under Analytics has access to it.